**Q: First time producing a TLS certificate by hand. For an MCP tunnel in Claude Enterprise, what should I end up with on disk, and what are the files called?**

When you issue the server certificate yourself, you need two files, `tls.crt` and `tls.key`, and both must be PEM-encoded.

The key has rules of its own. It cannot have a passphrase, and it must be one of two types:

- RSA at 2,048 bits or larger
- ECDSA on the named curve P-256, P-384, or P-521

For example, a passphrase-free RSA key of exactly 2,048 bits qualifies, and so does a passphrase-free ECDSA key on P-521. An ECDSA key on any curve outside those three falls short.